**When the error message addresses the administrator**

A museum's collections manager forwards a screenshot to Ingrid, who looks after the museum's Claude Desktop on 3P (third-party) setup. A connector that came with a plugin won't work, and the message asks to "add the connector for your organization". Ingrid isn't sure what she is supposed to add, or where.

That wording, like "set it up as a managed connector", means she can replace the plugin's remote MCP server with a managed one. She adds an entry to the administrator setting `managedMcpServers` with a `transport`, the plugin server's `url`, and either `oauth` or `headersHelper`. Claude Desktop uses an entry with the same `url` or the same name in place of the plugin server.

With `oauth`, the collections manager then opens **Plugins**, clicks **Add** beside the entry under **From your organization**, and signs in.